# FAQ: Agent Skills for developers on cloud platforms

*Agent Skills package instructions, metadata and optional resources that Claude uses automatically when a request calls for them.*

**We reach Claude through a cloud platform. Do the Claude API rules for Skills apply to us?**
Yes, provided the platform offers Skills. The supported ones are Claude Platform on AWS, Claude Models on Google Cloud (Anthropic managed) and Microsoft Foundry. Exceptions fall under sharing scope and per-platform availability. Foundry, for example, supports Skills only on Hosted on Anthropic deployments, and the skill version download endpoint (`GET /v1/skills/{skill_id}/versions/{version}/content`) isn't supported there.

**How does a Messages API request name a Skill?**
Each Skill gets an entry in `container.skills` with its `type` and `skill_id`. Pre-built and custom Skills use this same mechanism.

**Is listing the Skill sufficient?**
No. The request also needs the code execution tool, whose container hosts the Skills.

**Which identifiers select Anthropic's document Skills?**

| Format | `skill_id` |
| --- | --- |
| PowerPoint | `pptx` |
| Excel | `xlsx` |
| Word | `docx` |
| PDF | `pdf` |

**Can a Skill call our web service or add a library while it runs?**
Neither is possible through the API. The container is sandboxed, without network access and without runtime package installation.

**Are Skills limited to the API?**
They span Claude's agent products, so Claude Code, claude.ai and Claude Managed Agents support them too. Usage varies by product. Managed Agents, for instance, attaches skills in the agent's `skills` array or loads them from a GitHub repository mounted on the session.